**A plugin that Claude Code cannot install because of its name**

An entry named `_formatter` or `-lint` starts with punctuation, and one named `café` uses a letter outside a-z and A-Z. Claude Code installs none of these. The same characters in the marketplace's own name block installation of plugins from that marketplace. Names may hold ASCII letters, digits, dots, underscores and hyphens, beginning with a letter or digit, because each one becomes half of the plugin id, written `plugin@marketplace`. To find an offending name in `marketplace.json`, run `claude plugin validate`, which raises an Error beginning `Claude Code cannot install`.